Life sciences questions often span several kinds of records at once, such as drug products, companies, clinical trials and indications, or deals, financings, mechanisms and targets. Structured, real-time data on all eight of these, connected to one another and to the underlying source documents, is what the Claude marketplace listing for Maven Bio says that plugin supplies to Claude.